**`profile.programs` on a retrieved user profile**

`profile.programs` is the attribute a platform inspects to learn whether Anthropic has approved an end customer's user profile for Enterprise Frontier Safeguards (EFS). With the Anthropic Python SDK:

```python
import anthropic

client = anthropic.Anthropic()
profile_id = "uprof_011CZkZCu8hGbp5mYRQgUmz9"

profile = client.user_profiles.retrieve(profile_id)

print(profile.programs)
```

The value to check within it is `programs.efs.status`. When that reads `active`, onboarding on Amazon Bedrock can move forward; until then the platform waits. C# and Go code refers to the same field as `Programs.Efs.Status`.